**Q: Is it true that some pieces of the Salesforce Development plugin for Claude Code run locally on my own machine?**

Yes, three included components do. The plugin's listing in the Claude marketplace marks Salesforce API Context, Salesforce LSP and Salesforce Metadata Experts with the label "Runs on your computer." They ship alongside the rest of the Salesforce Development plugin's contents: skills such as `platform-apex-generate`, slash commands such as `/org`, the `salesforce-dev` agent, and hooks for six events. The same listing also says that the plugin assists through Salesforce-hosted MCP servers, in addition to validated skills and the Salesforce CLI.